No paging loop is needed in a client for Security posture results on Claude Platform's Compliance API, since a single response holds all the entries that the endpoint returns for the organization. Appending a control's ID or a word like "summary" to the URL does not reach anything either: such subresources do not exist. A program that cares about one control, or about totals, fetches the full response and works through its `controls` array, which always contains at least one entry.